Each family-tree request at a genealogy service kicks off a home-made script that describes, from scratch, where the Claude agent should run and what network it can reach. The developer is tired of maintaining that script.

In Claude Managed Agents, this is the territory of environments, one of the core pieces alongside agents, sessions and vaults. An environment carries cloud and networking configuration. It has management endpoints, so it can be administered through the API, and it has a reuse model, which is what to design around in place of the per-request script.

Cloud containers have settings of their own. A cloud container has a runtime, image configuration, and network and storage settings. Questions about the image or storage for the record-processing work belong with the cloud container.